Pub-quiz questions are the product of a small generator that has Claude search the web for trivia. Its developer copied a loop from an earlier project that replies to every tool call, and now cannot tell what to reply to a search.

Nothing needs to be sent. Web search on the Claude API is a server tool: Anthropic executes it, and in a turn with only server tool calls the result blocks, such as `web_search_tool_result`, are normally already in the response. `tool_result` blocks are for client tools, which appear as `tool_use` blocks. The exception to reading the response and finishing is a suspended turn, for example one with `stop_reason` `pause_turn`. The generator re-sends that assistant content as-is, with the same tools. If the request enables Resumable Messages, which are in beta, it continues with the resumption token.